To reach the torque values in a wind-farm inspection tool's instructions, Claude has to follow a chain: the main file points to a turbine guide, the guide points to a gearbox page, and that page points to the table. The developer split things this way to keep the main file short.

Splitting was reasonable, but the chain is too deep. In an Agent Skill, a directory with a `SKILL.md` file and supporting files that Claude reads on demand, additional details go into separate files when needed, and file references stay one level deep. The Skill should also use progressive disclosure appropriately, so that Claude loads just what each task requires.

The developer links all three files directly from `SKILL.md`:

```markdown
See reference/turbines.md for inspection order.
See reference/gearbox.md for gearbox checks.
See reference/torque_values.md for torque tables.
```

Unread files consume no context tokens.